**Google and GitHub Actions as identity providers**

Google and GitHub Actions are examples of providers with a single `issuer_url` for all their customers. People outside your organization can therefore obtain valid tokens, and your `roles` entries alone keep them out of a self-hosted Claude Managed Agents server. On an upgrade from 0.17.0 or earlier, the new release refuses to start with some unsafe entries but misses others. Change the provider's issuer entry so that it follows the rules for providers that other organizations share.